Some Advisor Center workflow requests belong in the web experience, and others cannot be finished by any other skill that is loaded or by a direct tool. Asking to open the tax evaluator or to run a tax analysis are listed examples of requests that get routed. In the BlackRock Advisor Center plugin for Claude, the skill that routes such requests is `ac360-capability-router`, whose name refers to AC360, or Advisor Center 360°.